The team behind a travel-planning assistant on `claude-opus-5-6` defines several tools and wonders how to say which ones Claude should invoke itself and which ones belong inside a script. The Claude API handles this through the `allowed_callers` field on each tool definition. The field is part of programmatic tool calling, where Claude's code calls tools from a code execution container (tool version `code_execution_20260120` or later).

It takes one of three forms:

- `["direct"]` guides Claude to call the tool directly. A tool that omits the field gets this default.
- `["code_execution_20260120"]` guides Claude to call the tool only from within code execution.
- `["direct", "code_execution_20260120"]` lets Claude call the tool either way.

The team gives its fare-search tool `["code_execution_20260120"]`, so a script can loop over many dates. The booking-confirmation tool has no `allowed_callers` at all, which leaves it as a direct tool.